**Briefing: where "The AI-native SDLC playbook" comes from and what it concludes**

*The document.* "The AI-native SDLC playbook" is a guide by Louis Claxton, published on claude.com on August 21, 2026. SDLC stands for software development lifecycle, which most organizations run as six stages: planning, design, building, testing, deploying and maintaining software.

*Origin of the advice.* The playbook says that it consolidated many of the real best practices that Anthropic's Applied AI team executes on a daily basis for its customers. It thanks Jim Blackhurst, Will Steuk and Jamal Arif for their contributions and says that it was inspired by and built on much of their previous work.

*The problem it starts from.* Code is no longer the bottleneck, the playbook argues. Once the build phase runs faster than the traditional lifecycle allows for, the constraint moves mainly to planning, review and testing, and deployment, which still run at human speed. Line-by-line manual review cannot keep up when agents write most of the diff, and governance costs rise because exceptions still go through meetings and committees that meet weekly or monthly.

*The conclusion.* In its closing thoughts, the playbook states that models and harnesses have become more advanced, and that this allows organizations to transform the entire lifecycle as well as how they produce code. It attaches two qualities to this transformation. Human judgement remains central to the process, and the governance and regulation requirements of large enterprise organizations are considered. The playbook condenses the point into the line "The loop keeps running. Human judgement stays above it."